**Pressing Windows key combinations through computer use**

Windows key plus Tab, Windows key plus a number key, and Windows key plus a symbol key were placed behind a permission on 2026-11-10. From Claude Desktop v5.1231.0, computer use on Windows had to hold that permission before it could press any of those three kinds of combination. Its name in the app is "Use system shortcuts".